Grant proposals in a nonprofit's writing tool take weeks, and many drafts hold reasoning produced by Claude Fable 5 or Claude Mythos 5.1. The developer plans an upgrade and assumes that Claude Opus 5.6 will pick up where those drafts left off.

It won't read that reasoning. Preserved thinking on Claude Platform governs which thinking blocks (earlier-turn reasoning sent back with the history) a model can use. Blocks from Claude Fable 5.1, Mythos 5.1, Fable 5, and Mythos 5 are read by Claude Fable 5.2, Mythos 5.2, Fable 5.1, and Mythos 5.1. Claude Opus 5.6, Opus 5.5, Sonnet 5.6, Sonnet 5.5, and Haiku 5.5 can't read them.

Upgrading the drafts to Claude Fable 5.2 or Claude Mythos 5.2 keeps the reasoning. Choosing Claude Opus 5.6 causes no error from those blocks: the API drops them for the request, doesn't bill them, and Claude answers without them.